`subject_prefix`, `audience`, `claims`, and `condition` are the matchers available on a federation rule in Workload Identity Federation for the Claude API. `subject_prefix` is an exact match such as `system:serviceaccount:prod:worker`, or a prefix match when it ends in `*`. `audience` is an exact value, `claims` is a map of exact claim values, and `condition` is a Common Expression Language (CEL) expression for complex logic. Any combination is allowed, provided at least one of `subject_prefix`, `claims`, or `condition` is set. Anthropic accepts the JWT only if every configured matcher passes.